Fable 5.2 arrived as an alias target in Claude Code v2.1.321, following Fable 5.1, which arrived in v2.1.257. Both updates excluded Claude apps gateway sessions. Going further back, Claude Code versions earlier than v2.1.154 gave Fable 5 on every provider. Each of these models was, in its turn, what a user got by selecting the `fable` alias.